A meal-planning app makes Claude Haiku 5.5 call its save-plan tool on every request by naming that tool in `tool_choice`. The developer wants the model to weigh a household's preferences before filling in the plan, yet each response begins with the tool call and no reasoning comes ahead of it.

Forcing the call causes this. In the Messages API, `tool_choice` governs whether the model must use a tool. When it is set to `any` or to a named tool, Claude Haiku 5.5 skips thinking, the reasoning step ahead of its output, and the response starts with the tool call.

To let Claude Haiku 5.5 think first, the developer should send this value:

```json
{ "tool_choice": { "type": "auto" } }
```

The call is then no longer forced, so the prompt must say when to use the tool, for example: "Once you have chosen the week's meals, call the save-plan tool."